Leave the effort parameter unset in a Claude API request and the level applied depends on the model. With Claude Haiku 5.5, Claude Sonnet 5.6 or Claude Opus 5.6, the request runs at `medium`. Only two models in this comparison run at `high` by default, and both have always-on adaptive thinking, where effort steers how much the model chooses to think. One is Claude Fable 5.2, and the other is its counterpart for verified organizations, Claude Mythos 5.2.